**Q: Beginner question, sorry! People mention "phases" in Claude Managed Agents workflows. What is a phase, and why would my app care?**

A phase is a named stage of a workflow run. In Claude Managed Agents (beta), an agent writes a workflow, a program that runs many agents, and that workflow can divide its work into phases. A contract review might have one phase named "Read the contracts" followed by another named "Reconcile the findings."

Phases matter to your app because they are how you track progress. The run reports phase events on the session's event stream, and following those events tells you how the run is advancing through its stages.